**Faster prototyping and AI at every development stage**

Faster prototyping and smarter analysis across an enterprise are benefits that Anthropic attributes to Claude in one customer account. That account also describes AI being integrated from discovery and design through build, test and deployment, which together make up the software development lifecycle. The company doing this is Travelers, in the case study "Deepening risk expertise through AI."